Users typing a Claude Code slash command, and the autocomplete that assists them, can be told which arguments the command expects. The author writes the argument names in the form `[arg1] [arg2] [optional-arg]` inside the command file's YAML frontmatter. Nothing is set by default, and the string is not required. The field that carries this information is `argument-hint`; a command taking one pull request number could declare it like this:

```yaml
argument-hint: [pr-number]
```